**Reading a 403 from an archive request**

When a request to archive a federation rule through the Claude API fails with HTTP status 403, the response body can identify the failure more precisely. The place to look is `error.details.error_code`. Besides the general HTTP errors shared by every method, the Archive Federation Rule endpoint has one specific code that appears in that field with a 403 status, and its value is `sandbox_egress_restricted`.